**Aren't Claude Managed Agents sessions covered by ZDR, with transcripts gone once the run ends?**

*I assumed that a session disappears as soon as the agent finishes its task.*

Both assumptions are wrong in the general case. Claude Managed Agents (beta) is not eligible for ZDR (zero data retention). There is one exception: self-hosted Managed Agents under Legacy ZDR.

As for transcripts, a Managed Agents session is a stateful resource. Its transcript stays in place after the agent stops working and persists until you delete it. If you want a transcript removed, deleting it is a step that you have to take yourself.